**Who does the work in user-explicit activation of Agent Skills**

User-explicit activation, where a person invokes an Agent Skill directly (commonly with `/skill-name` or `$skill-name`), puts the work on the harness, the agent software around the model. The harness looks up the skill and injects its content into the conversation. The model receives the skill's instructions without needing to take an activation action of its own. To help users find this feature, an agent can add an autocomplete widget that lists the available skills as the user types.